Most of the work in a podcast-production agent on the Claude API calls for judgment: shaping an episode outline, choosing quotes. One step is routine, namely tagging transcript segments by speaker topic. The developer's plan is to flip the conversation to a cheaper model for that step and flip back afterwards.

The plan collides with prompt caching, which reuses the unchanged prefix of earlier requests. Switching models mid-session invalidates the cache.

The workaround is a subagent, a separate agent spawned to handle one sub-task. Give the subagent the cheaper model and the tagging job, and keep the main loop on a single model throughout, so the main loop's cache is not invalidated by a switch. On Managed Agents, such a subagent is a `multiagent` roster entry, which is where the podcast agent's tagging helper would be set up.